**Q: Surely a tool version that Claude Opus 5.5 accepts on Amazon Bedrock still works one release later? Our computer use setup is `computer_20251124`.**

It doesn't. On Amazon Bedrock, Claude Opus 5.5 and Claude Sonnet 5.5 accept `computer_20251124`, but Claude Opus 5.6 rejects it with a 400 error. Three changes fix this:

1. Declare the `computer_toolset_20260801` toolset in place of the old tool.
2. Drop the beta header of the earlier version.
3. Update the agent loop, the code that runs Claude's actions and returns results.

In the loop, handle every `tool_use` block in a turn, because Claude can send several actions at once. Read each action from the block's `name` instead of `input.action`, and echo the block's `toolset_name` on the matching result.